**Tunnel OAuth configuration and split metadata: refresh timing**

When an MCP tunnel connector in Claude Enterprise uses a Tunnel OAuth configuration or split metadata, Claude saves two documents together: the OAuth metadata of the MCP server and that of the authorization server. If both reads succeed, Claude reads both again at sign-in once the saved copy is more than 5 minutes old. If either read fails, Claude can go on using the saved copy for up to 24 hours, and a correction to either document, such as to `resource`, has to wait.